A board-game companion app streams scenario setups as schema-shaped JSON to players' phones. Its HTTP client treats ten seconds of silence as a dead connection. On Claude Sonnet 5.6, healthy requests are being cut off mid-response, and the developer suspects the network.

The pauses are expected. When Claude Sonnet 5.6 streams structured outputs or strict tool calls over the Messages API, the output arrives in larger pieces, with up to 30 seconds between events. An idle timeout, the limit on how long a connection may go without data, will fire early if it is shorter than that gap.

The fix is to raise short idle timeouts so that they tolerate a 30-second wait between events. In this app, the ten-second limit in the HTTP client has to go above 30 seconds.